If the error ``a `tool_result` that holds a `tool_reference` block`` concerns the late result that ends an async call (a result sent after the call's first one), the Claude Messages API fix is to take the `tool_reference` blocks out. A result left with no `content` then needs short text that says how the call ended. Removed blocks don't reach Claude. Where Claude might need them, from this result or from a progress update, convert that one call into an ordinary call with one final result holding only the blocks. The wait tool stays in `tools`, and other calls can remain async.